**Credentials for a Claude Tag audit script**

A script that reviews Claude's Slack channel settings and lists where Bundles (named sets of access) are attached authenticates with an Enterprise Admin API key. For SDK code that builds its client without an explicit key, such as `anthropic.Anthropic()` in Python, the key goes in `ANTHROPIC_API_KEY`. As for permissions, one scope covers the whole audit on the beta, Claude Enterprise-only Claude Tag API: `read:claude_tag`.